During an agentic loop, Claude Opus 4.7 can be shown a running countdown of tokens so that it prioritizes work and finishes gracefully as they are used up. The allowance is advisory and spans the whole loop: output, tool results, tool calls, and thinking. This Claude API feature launched in beta, requires the `task-budgets-2026-03-13` beta header, and is called task budgets.